**Where a discovered tool's definition is placed**

Deferred tools, meaning those with `defer_loading: true`, are left out of the system-prompt prefix that the Claude API builds. Their definitions arrive by another route. When Claude 4.5 or a later model finds one with the tool search tool, the API adds a small block inline in the conversation and replaces that pointer with the complete definition before Claude reads it. The small block names the tool in `tool_name` and has the type `tool_reference`, as in `{ "type": "tool_reference", "tool_name": "get_weather" }`.